**Q: Total beginner question. A feature I want is marked beta. How do I turn it on if my company uses Claude through Claude Platform on AWS?**

Send the standard `anthropic-beta` header with your request, the way you would on the first-party Claude API. That header is how beta features are accessed on both.

The feature is likely to be there, too. Anthropic operates Claude Platform on AWS as well as the first-party Claude API, so most new features and beta headers reach the AWS offering without a separate integration step. "Most" leaves room for exceptions: Anthropic documents a set of feature limitations for Claude Platform on AWS, and anything listed there departs from parity. Check that list for your particular beta before building on it.